**Q: Baseline numbers, please. How big was the Claude in Chrome prompt injection test, and how often did attacks land without mitigations?**

A: Anthropic's adversarial testing, reported on August 25, 2025, evaluated 123 test cases representing 29 different attack scenarios. Browser use without Anthropic's safety mitigations showed a 23.6% attack success rate when deliberately targeted by malicious actors. The attacks were prompt injections, meaning instructions hidden in websites, emails or documents to trick an AI into harmful actions. One condition applies to the figure: Anthropic conducted all red-teaming and safety evaluations of the pilot version of Claude in Chrome in the extension's experimental "autonomous mode."